**Q: I'm new to Anthropic's Clinical Trial Forecast skill. When it fact-checks its own report, does it only pull out the numbers?**

No, numbers are just one category. The skill's claim-extraction prompt tells Claude to extract the headline claims of the probability-of-technical-success forecast "that a skeptical reader would want checked." That covers five groups:

- every bottom-line, summary or thesis bullet
- every issue heading that asserts a fact
- every quantitative fact that carries a recommendation or an estimate
- every stated simulation parameter value with its justification, if the report has a model
- every recommendation

A heading that states a fact or a plain-language recommendation is therefore extracted alongside the figures.